**Reviewing hundreds of documents with many agents**

Suppose an agent receives hundreds of documents to review on a self-hosted Claude Managed Agents server. It can write a script that assigns each document its own agent and then merges all the results. The server runs this script in the background as a workflow run. The feature that makes this possible is named dynamic workflows, and it is in beta. Organizations without access to self-hosted Claude Managed Agents contact their Anthropic account team to request it.